Error handling alone won't catch lost reasoning on Claude Fable 5.2 or Claude Mythos 5.2. If thinking blocks (the model's reasoning) arrive from an account other than the one that produced them or one linked to it, the API drops them and still completes the request; this rule is account-bound thinking. If a conversation changes models, for instance going back to Claude Fable 5.1, certain switches silently lose the reasoning, a topic called preserved thinking across models. Confirm that a particular switch retains reasoning ahead of time, whichever direction it goes.